A regional football league generates its weekly newsletter from match reports on club websites. It reaches Claude through a Microsoft Foundry deployment hosted on Azure, and its developer hopes Claude can open each report and trim the page down before reading it.

Opening the reports works. On Azure-hosted Foundry deployments, the web fetch tool, which retrieves webpages and PDFs, is available through the Messages API on all models. The trimming is not offered there: these deployments support only the basic version, `web_fetch_20250910`. They have no dynamic filtering (Claude writing and running code to filter fetched content before it reaches the context window), no response inclusion and no cache bypass.

The entry in the request's `tools` is therefore:

```json
{
  "type": "web_fetch_20250910",
  "name": "web_fetch",
  "max_uses": 5
}
```

To keep oversized pages from consuming too many tokens, the developer can set `max_content_tokens` on that tool.